**Reading a tear sheet headed "Private Company"**

A tear sheet with "Private Company" displayed prominently in its header leaves out six items: stock price, 52-week range, beta, stock performance, consensus estimates and trading comps. Its weight falls instead on ownership structure, relationships, the business overview and any financials that can be found. The queries behind it are unchanged, because S&P Capital IQ covers private companies too, though thinner results are expected. This treatment is prescribed for Claude by the tear-sheet skill in S&P Global's plugin, in the GitHub repository anthropics/financial-services.